An organization on the Enterprise plan can have Claude's old Slack sessions removed automatically once they've gone unused for a chosen number of days, from 30 up to 36,500. The rule reaches thread, channel, and direct message sessions alike, including ones whose inactivity already exceeds the chosen number. Deletion is permanent and silent: people get no notice, and neither a particular channel nor a particular person can be left out. The control for this in Claude Tag is named **Retention period for Claude Tag sessions**.